# What lasts and what doesn't in the Claude Tag API

Claude Tag puts Claude in Slack as a teammate, and Claude Enterprise organizations can automate it with the Claude Tag API (beta header `experimental-claude-tag-2026-10-21`). Three things that an automation touches have very different lifetimes.

| Item | How long it lasts | What to plan for |
|---|---|---|
| A setting written by the API | Until the next change to that setting | Someone may edit it by hand |
| An Enterprise Admin API key | Beyond its creator's departure | It is organization property |
| Removal of a channel from Claude Tag | Permanently | Sessions and memory are deleted |

**Settings are the least durable.** Scripts aren't the only writers, because people change the same settings in claude.ai and in Slack. Timing alone settles a conflict: whichever change came later applies, with no preference for the API or for either interface. Claude Tag read-only mode stops most of the manual edits, though it doesn't stop all of them.

**Keys are more durable than many teams expect.** The Enterprise Admin API key that authorizes these requests belongs to the organization. An employee who created one can leave, and the key goes on working.

**Removal is final.** Taking a channel out of Claude Tag deletes two things, the channel's sessions and its memory, and no undo exists.

The contrast shapes how much care each operation needs. A wrong instruction can be corrected by sending the right one afterward, since the later write applies. A wrong removal has no such correction, so a script should confirm that it has the intended channel before it removes anything.